A developer weighing speed against spend on the Claude API needs to see every option that suits the workload, including those that add to the bill. Leaving a costlier option out is as wrong as promoting it. The right treatment is to list it and label it as more expensive. Concurrent subagents, a larger model and a higher effort level are among these paid levers, and each stays on the shortlist when it fits.